The `page` query parameter of `GET /v1/compliance/apps/sessions/local`, the Compliance API list of sessions on Claude Enterprise users' machines, takes the token that the previous response returned in `next_page`:

```bash
curl --fail-with-body -sS -G \
  "https://api.anthropic.com/v1/compliance/apps/sessions/local" \
  -H "x-api-key: $ANTHROPIC_COMPLIANCE_ACCESS_KEY" \
  -H "anthropic-version: 2026-10-21" \
  --data-urlencode "page=page_AAEfQx7mPdLkq9Rt2VwHbZk"
```

Paging moves forward only and ends when `next_page` is `null`; no `has_more` field exists. Finish within 24 hours of the first request. An older cursor is still accepted, but it is re-evaluated against the current retention boundary and can skip sessions whose oldest retained activity is about to age out.